**New to agents here. My agent runs on Claude Fable 5 and uses a few skills I wrote. When a task shows that a skill is lacking, do I have to make every edit by hand, or can the model help?**

The model can help. Claude Fable 5 does a good job of updating skills while it works, drawing on what the current task teaches it. A lesson that comes up mid-task can therefore become a revision to the skill during that same work.

This is useful if your skills were first developed for earlier models. Those are often too prescriptive for Claude Fable 5 and can lower output quality, so review them yourself too and consider dropping older instructions where default performance is better.